**One position won't resolve in the analytics platform. If I tell Claude to pick a reasonable proxy, that counts as my choice, doesn't it?**

It doesn't. The /pre-meeting skill in Anthropic's Claude for Financial Advisors plugin rules out stand-in holdings, meaning positions used in place of what the advisor actually supplied. No portfolio is saved to the analytics platform on positions you didn't provide, and a proxy for a position that wouldn't resolve is never Claude's own pick. The skill addresses your case directly: being asked to choose one "is not the advisor naming it". A proxy has to be one that you name yourself.